**I've used Claude on Amazon Bedrock for a while, but today I noticed `stop_sequence` as the reason a response ended. What triggers that one?**

It comes from your own request. The stop reason `"stop_sequence"` on a Claude response from Amazon Bedrock means that Claude encountered a stop sequence that you, the developer, provided, and stopped generating there.

You find it in the same place as the other stop reasons, `response["stopReason"]` in Python. It isn't a tool request, which would be `"tool_use"`, and it isn't the output limit, which would be `"max_tokens"`. It is also separate from `"end_turn"`, where the model finishes its response naturally. A multi-turn tool loop that continues only on `"tool_use"` will exit when it sees `"stop_sequence"`.